The `/fast` command turns fast mode on in the Claude Code terminal.

```
/fast
```

Anthropic's changelog entry of November 10, 2026 illustrated this with a Claude Code terminal running Claude Fable 5.2 via Google Vertex AI. That entry announced fast mode support on Google Cloud in the Global, US, and EU regions, for Claude Code 2.1.322 or later.